An auditor who finds a flawed case in a pipeline-produced eval set for a Claude API application could edit or remove that one item. Doing so leaves behind other cases damaged by the same upstream defect, since they all came from the same process. Changing the code or process that creates the cases and then producing the set again addresses the cause. The eval health checklist for Claude Platform sums this up as "fix the generator, not the filter."